**Retiring a credential store when a client project ends**

Priya runs a small automation agency. One client's contract has ended, and the store of logins that her agents used for that client still sits in her account. She wants to archive it from a script.

The store is a vault in the Claude API, and the beta Archive a Vault endpoint handles this job. It takes a POST request to `/v1/vaults/{vault_id}/archive`, where `{vault_id}` is replaced with the identifier of the vault:

```
POST /v1/vaults/vlt_011CZkZDLs7fYzm1hXNPeRjv/archive
```

The method is POST, and the word `archive` comes last in the path, after the vault's ID. Because the endpoint belongs to the beta API, the documented requests send the header `anthropic-beta: managed-agents-2026-04-01`. Priya adds that header to her script along with her authentication.